**`/deadlines --update`**

`--update` is the mode of the `/deadlines` skill that modifies a deadline already logged. The skill belongs to the legal-clinic plugin for law school clinics in anthropics/claude-for-legal. The mode takes the deadline's id:

```
/deadlines --update [id]
```

Common updates are a changed due date (for example after a court continuance), a changed owner after reassignment, and added notes. Each update writes a dated note inline, which keeps the history visible in the entry itself.